**Q: A teammate told me that anything sent through Claude's Message Batches API takes a full day to come back. Should I plan for that on every job?**

Your teammate is quoting the upper bound. The Message Batches API, which runs Messages API requests asynchronously at 50% of standard prices, finishes most batches within 1 hour. The 24-hour figure is the maximum processing time. For planning, expect that results will usually be ready inside an hour, while building your pipeline so it still works if a batch uses the whole 24 hours. A fixed wait is the wrong tool here: check the batch's `processing_status` and start reading results when it becomes `"ended"`.